**Worked example: a Claude Code subagent that remembers across projects**

Priya works in several repositories on one laptop and wants a reviewing subagent that builds up knowledge in all of them. A subagent is a helper with its own system prompt and tool access, defined by a Markdown file with `name` and `description` frontmatter.

She saves the definition as `~/.claude/agents/reviewer.md`. That directory uses the same format as a project's `.claude/agents/` and makes the subagent available in all her projects on the machine.

```markdown
---
name: reviewer
description: Reviews changes and notes recurring problems
memory: user
---

Review the change and point out recurring problems.
```

When she or Claude invokes `reviewer`, it runs in its own context window. Because the frontmatter says `memory: user` and auto memory is on, the subagent stores what it learns in `~/.claude/agent-memory/`, and that knowledge persists across all projects. On each run, the first 200 lines of its `MEMORY.md`, capped at 25KB, load into its system prompt. Had she wanted notes limited to one repository, `memory: project` would have placed them in that project's `.claude/agent-memory/`.

Her main session keeps a different file with the same name: `~/.claude/projects/<project>/memory/MEMORY.md`. That one is the auto memory index, which points to topic files holding the detail. Claude creates and updates it while working, and Priya may edit or delete it. Its first 200 lines, again capped at 25KB, load at session start while auto memory is on.